A recipe-planning app lets people chat with Claude after a one-tap signup, so its developer knows almost nothing about them: no name, no country, no email. He wants Anthropic to distinguish one user's requests from another's and wonders whether he must first build a longer signup form.

No such form is needed. A Claude Platform user profile, which lets Anthropic tell one end customer's requests apart from others', requires no identifying information to create or use. Every field is optional, so a request to `POST /v1/user_profiles` can carry an empty JSON object as its body:

```json
{}
```

The response returns the user profile with its `uprof_` ID. He saves that ID against the user's record and sends it on each request made for that user. How much detail goes into a profile is his choice.